Implementation notes written for the Long-Horizon Coding Agent Demo should match the sequence in which its agent works. Shared types and a frontend scaffold come first (Phase 1). CDK infrastructure with stub Lambda handlers follows (Phase 2a), and full handlers arrive once the CI/CD pipeline has deployed (Phase 2b). The frontend is then connected to the live API (Phase 3), and polish and tests close the work (Phase 4). This sequence is labelled "AGENT BUILD ORDER" in `prompts/BUILD_PLAN_TEMPLATE.md`, part of anthropics/riv2025-long-horizon-coding-agent-demo, which is archived and no longer maintained.